The report template of the equity-research earnings command in Anthropic's anthropics/financial-services repository devotes page 1 to an earnings summary. Its header shows the rating with the new and prior price target:

```
Rating: BUY | Price Target: $XXX (from $XXX)
```

Below sit a "KEY TAKEAWAYS" list and a "RESULTS SNAPSHOT" table with columns for Metric, Actual, Consensus and Beat/Miss. The rows are Revenue, EPS and Gross Margin, and the gross margin difference is given in basis points (`+XXbps`).